# Briefing: What a Reviewer Can Check in a single-agent-loop-kit Inventory

**Background.** The skill in Anthropic's single-agent-loop-kit audits a multi-agent system before any subagent is folded into the main agent. Claude copies the skill's `templates/inventory.tsv` to `single-loop/inventory.tsv` and writes one row per agent, with single-line cells and semicolons between items. The plan is what the person is meant to read; the inventory stands behind it as the record.

**Coverage.** A row is due for anything with its own system prompt and its own model loop or context that a router or another agent calls. Such agents turn up in prompt files and strings and the code sending them, agent classes, graph nodes, handoff or delegate tools, "agents as tools", and agents exposed to the main agent through MCP.

**Columns.** Each row carries `agent`, `owner`, `prompt`, `tools`, `invoked_by`, `returns`, `talks_to_user`, `context_read`, `traffic`, `chains_with`, `evals`, `verdict`, `evidence` and `confidence`.

**Large reads.** A subagent that consumes logs, long documents or big search results may deserve its own context. The rough threshold is tens of thousands of tokens per call; a few thousand falls short. The audit first asks whether the tool could filter, search or paginate. Where it could, `fold` with a better tool is often preferable, and the owner receives it as an open question.

**Paired agents.** Two subagents that chain on each other's output, read the same data, or run together in most traces both get `merge:<other>`, naming each other. The kit regards this as cheap and fairly safe, since the main agent changes least (one list entry replaces two) and a handoff vanishes along with the summary lost in it. The busier member sets the pair's rank, and two thin subagents can be folded together in one change without merging first.